**The four edits an SDK helper makes to a schema**

SDK transformation is how most Claude SDK helpers for structured outputs handle a JSON schema that uses unsupported features. The helper makes four edits:

1. It removes unsupported constraints, for example `minimum`, `maximum`, `minLength` and `maxLength`.
2. It adds each of those constraints to the description of the field that had it.
3. It puts `additionalProperties: false` on all objects.
4. It filters string formats down to the supported list.

The Java SDK is an exception. It performs no transformation and rejects unsupported constraints through local schema validation.